Two developers work on a language-tutoring app. One syncs the Claude Managed Agents files from her laptop. Her colleague pulls the repository, runs the same sync, and the team ends up with two tutor agents.

The missing piece is `claude-lock.json`. The first run of `ant apply` (Anthropic CLI, `ant` 2.18.0 or later) writes this file, which records each resource's ID. Later runs read it to update the same resources instead of creating duplicates. She had never committed it, so his run had no record of her agent.

The first run writes the file in the directory where the command is run, so run it from the repository root:

```sh
ant apply agents/tutor.md environments/cloud.yaml
```

Then commit `claude-lock.json` alongside the resource files. Later, a bare `ant apply` reconciles every file that the lock file already tracks.